Tier 1 of the access ladder in Anthropic's Claude for Manufacturing plugin is the case where a vendor-native or hosted MCP server already exists. The ladder's reference calls it "The most common good outcome, and the one most likely to be missed." Its explanation is that several manufacturing vendors have shipped MCP servers quietly, without announcing them anywhere the customer would see. It rates Tier 1 the best available outcome, with no repercussion. The customer gives up only whatever the vendor's MCP doesn't expose, and that should be named explicitly rather than discovered later.